# Worked example: a report export as an MCP task in Claude Code

Priya works in an interactive terminal session on Claude Code v2.1.330. Her reporting server is a remote MCP server that supports tasks, configured without `headers` or `headersHelper`, and she hasn't made Claude wait for task results.

She asks Claude to export the quarterly report and then fix a failing test. The server chooses to run the export as an MCP task, meaning a long job it performs itself. The tool call comes back once the job is accepted, so Claude moves on to the test. The footer reads `1 MCP task` while Claude Code checks the job's status.

Later she opens `/tasks` to look at the export. The task needs input and opens an elicitation dialog, the prompt through which a server asks the user a question. She sees it only after closing `/tasks`. Unsure of the answer, she presses `Esc` to postpone, which works on v2.1.324 or later when Claude isn't set to wait for the result. To bring the question back, she runs `/tasks`, opens the task's details and presses `Enter`.

She answers and backgrounds the session. The export moves to the background session, because it began in the current main conversation, its server is remote with neither header setting, Claude wasn't made to wait, and her version meets the v2.1.330 minimum. To collect the report, she attaches to that background session and asks Claude for the result.

A finished task leaves a transcript line like `MCP task <server task id> (<server>/<tool>) completed.` Had a subagent's call become the task in a terminal session, that subagent would have waited for the result.